A hardware-store owner's nephew wrote a Python tool that sends photos of loose bolts to Claude on Google Cloud's Vertex AI for counting. The totals are sometimes off by one, so the owner recounts by hand.

Giving Claude a methodology, a defined procedure to follow, addresses this. The prompt tells Claude to identify and number each object one at a time, then verify with a different counting method. The Claude Academy course on Vertex AI uses this prompt for marbles:

```
Analyze this image of marbles and determine the exact count using this methodology:
1. Begin by identifying each unique marble one at a time. Assign each a number as you identify it.
2. Verify your result by counting with a different method. Start from the bottom-left corner and work row by row, from left to right.

What is the exact, verified number of marbles in this image?
```

In that example, Claude reached the correct count of 12. The nephew can swap "marble" for "bolt".